A quoting manager finds one line of a request with nothing to price from: nobody broke the part down into features and operations, and the plant has no routing for this revision. Does the quote stop?

It does not stop. In the claude-for-manufacturing plugin, the `quote-build` skill degrades when a line has no geometry estimate (the internal list of stock, features, setups and operations) and no current-revision routing. After Gate 3, the estimator's review point in Chain 1 (RFQ to quote), its ladder of hour sources starts at closed-job actuals if they exist. Otherwise it starts at first principles, which is rung 4, and labels the hours that way. The internal sheet says that the design step did not run and gives the reason, so the manager can see what the hours rest on.